Smartling is a cloud-based translation management platform. Its listing in the Claude plugin marketplace describes it as a system that global brands use to translate their content and to manage the localized versions at scale. The same listing offers a Smartling plugin for Claude, which makes the platform's translation and localization tools available inside an AI assistant.